**Disks that survive deletion and uninstall**

An operator may delete sessions, or uninstall self-hosted Claude Managed Agents from a Kubernetes cluster altogether, and still find the disks behind the `/workspace` volumes intact with their files. The storage class explains this result. No deletion of any kind removes a volume's disk or contents when that class's reclaim policy is set to `Retain`.